**We're adding Linked billing to our Claude OAuth app. Our support lead assumes customers only ever see our own screens, so there's nothing extra to train the team on. Is that right?**

No. With Linked billing, a feature of Claude Platform OAuth, your customers encounter three things your team should know: an approval page, spend caps, and emails. Anthropic describes all three in a guide titled "What your customers see," written so that app developers can support their customers. Have your support staff read it before they answer questions such as "what is this approval page?" or "why did I get this email?" Claude Platform OAuth is a Beta Service, so endpoints, parameters, and behavior can change during the beta.